`ZVA_API_KEY` is the environment variable that holds the Zoom Virtual Agent API key for the campaign SDK script. It belongs to the Web Embed Runtime group in the environment-variables reference of the virtual-agent skill, which is part of the partner-built Zoom plugin in Anthropic's knowledge-work-plugins repository. The group has four members in total:

```
ZVA_API_KEY
ZVA_ENV
ZVA_CAMPAIGN_ID
ZVA_ENTRY_ID
```